Twenty-four hours is 86,400 seconds, so a Claude Files API upload that should expire a day later is sent with that number. To display the resulting expiry time, PHP code has to allow for files that have no expiry, where the value is `null`. The `?->` operator covers that case. With the Anthropic PHP SDK (0.43.0 or later, no beta header), the duration goes in `expiresInSeconds` and the time comes back in `expiresAt`:

```php
use Anthropic\Core\FileParam;

$temporary = $client->files->upload(
    file: FileParam::fromResource(fopen('upload_me.txt', 'r'), contentType: 'text/plain'),
    expiresInSeconds: 86400,
);
echo $temporary->expiresAt?->format(DATE_ATOM), "\n";
```